Joining last sprint's team velocity from Linear with Claude Code usage metrics takes one shell command. The metrics travel inside the prompt as JSON, while Claude fetches the velocity data through the Linear MCP integration. Since the prompt handed to `claude -p` sits between double quotes, each double quote in the JSON is written `\"`, as these sample lines show:

```bash
  \"pull_requests\": 23,
  \"avg_session_duration\": \"28.5 minutes\",
```

The claude-code-monitoring-guide repository publishes this as its report generation command, in report-generation-prompt.md.